Eric Liu, Product Manager at Notion, described his company's role in agent work with the phrase "We are the translation layer to agents." He pointed to "Approval flows, suggested edits, all those things that humans already understand" as the mechanisms involved. Liu made the remark about Notion, the collaborative AI workspace whose agent orchestration is built with Claude Managed Agents, a suite of composable APIs for building and deploying cloud-hosted agents.